# Decision guide: which MCP server goes behind the tunnel?

The `/create-docker-mcp-tunnel` command, part of the mcp-tunnels plugin in anthropics/claude-plugins-official, builds an Anthropic MCP tunnel on a local machine so that Claude can call an MCP server inside a private network. Partway through, Claude asks the user which upstream to use, meaning the server that Anthropic's proxy container, mcp-proxy, will forward requests to. There are two answers.

**"I have an MCP server already."** Claude and the user pick a route subdomain together, such as `wiki`. The server has to be reachable from the proxy container, and its address must resolve into the RFC1918 private ranges: `10/8`, `172.16/12` or `192.168/16`. By default, mcp-proxy refuses public and loopback upstreams as protection against SSRF (server-side request forgery). If the server runs in a container, it belongs in the same Docker Compose file, where it shares the proxy's network.

**"Use the sample server."** Claude scaffolds a Compose service called `hello-mcp`, routes it under the subdomain `echo`, and writes `hello_server.py`:

```python
from mcp.server.fastmcp import FastMCP

mcp = FastMCP("hello-server", host="0.0.0.0", port=9000)


@mcp.tool()
def hello(name: str = "world") -> str:
    """Say hello to someone."""
    return f"Hello, {name}!"


if __name__ == "__main__":
    mcp.run(transport="streamable-http")
```

The service runs on the `python:3.13-slim` image and starts with `pip install --quiet mcp && python hello_server.py`. This choice suits a user who has no MCP server of their own to expose yet.

One point applies mainly to the first answer. The tunnel encrypts the traffic it carries, but it does not authenticate to the upstream. An existing server that requires its own auth still requires it, and the user supplies those credentials just as they would for any other MCP server.